**Which parts of the MCP specification would the file uploads effort touch?**

Three areas make up the specification work that the Model Context Protocol (MCP) File Uploads Working Group has in scope, all to be defined through SEPs, which are spec proposals. The first is declarative file input descriptors, placed on tool input schemas and on elicitation request schemas, so a server can mark an input as a file in either location. Second comes the wire encoding for file content. The third is the set of host-side handling requirements. This work is anchored on SEP-2356, which had Draft status in the charter as last changed on 2026-10-21.